**`rewind_conversation` in the Claude Agent SDK for TypeScript**

`rewind_conversation` is a control request that rewinds a conversation to a previous point. The Claude Agent SDK for TypeScript added it in version 0.3.186, and it shipped with durable resume anchor support. A host that wants to send this control request needs version 0.3.186 of the TypeScript SDK or a later one.